`VideoRenderElement_ACTIVE` and `ICustomizedShareRender` are two built-in features of the SDK-rendered approach in the Zoom Meeting SDK for Windows, where the SDK draws the video. The first provides active speaker tracking and the second provides screen share display. Under the self-rendered approach, where the app draws raw frames, neither comes built in: speaker tracking is manual, and the screen share has to be displayed manually from raw data. The Zoom plugin's Meeting SDK (Windows) skill marks the hybrid approach as a mix on both points.